Exceptions from a Java event-ticketing backend are forwarded automatically to the team's chat channel. One morning a message there contains an entire reply from Claude, pasted inside an error.

This is how the Claude Java SDK reports a failed conversion in structured outputs, the feature where Claude answers in JSON and the SDK turns it into an instance of a Java class. If an error occurs during that conversion, the error message includes the JSON response, so the developer can see exactly what couldn't be converted.

The same text goes wherever the error message goes. If the JSON response might contain sensitive information, there are two ways to handle it: avoid logging the message directly, or redact the sensitive details from it first. For this backend, that decision belongs in the code that catches the error before forwarding it to chat.